**Q: I'm new to Claude Code hooks. I'd like one script for brand-new sessions and another for when a session ends. Can a hook tell why a session began or finished?**

It can, through the `matcher` field, which filters when a hook fires. Each of these lifecycle events matches on its own field:

- `SessionStart` filters on how the session started: `startup`, `resume`, `clear`, `compact` or `fork`.
- `SessionEnd` filters on why the session ended: `clear`, `resume`, `logout`, `prompt_input_exit` or `other`.
- `Setup` filters on which CLI flag triggered setup: `init` or `maintenance`.

A `SessionStart` hook with `"matcher": "startup"` skips resumed, cleared, compacted and forked sessions. Notice that `clear` and `resume` appear in both session lists, so the event name decides whether you react to the start or the end. Without a matcher, the hook fires on every occurrence.